**`client.start()` succeeds but Zoom Rivet events stay silent**

In a Zoom Rivet SDK app, a successful call to

```
client.start()
```

does not prove that events are being delivered. The Rivet troubleshooting guide in the partner-built Zoom plugin (Anthropic's knowledge-work-plugins repository) treats a clean start followed by no event callbacks as the symptom of webhooks never reaching handlers. Two of its checks concern the endpoint URL set in the Marketplace: the URL must point to the correct module port, and it must include the `/zoom/events` suffix.